**The Azure default credential chain in Claude Code GitHub Actions**

The Azure default credential chain is how Claude Code obtains credentials in a GitHub Actions workflow for Microsoft Foundry. The `azure/login` step signs in with the workflow's OpenID Connect (OIDC) token, and Claude Code then picks up the resulting credentials through that chain. Separately, the model ID given to `--model` must match a Claude deployment in your Foundry resource. Anthropic's example passes this on the `anthropics/claude-code-action@v1` step:

```yaml
claude_args: '--model claude-sonnet-5'
```